A privacy program manager is triaging a shared wish list that a retail app will release next month. The feature involves no automated decisions about people, and he wonders which other legal colleagues should hear about it.

Because this is a new product feature or launch, the use-case-triage skill of the privacy-legal plugin in Anthropic's claude-for-legal repository has Claude suggest looping in product counsel with this command:

```
/product-legal:launch-review
```

According to the skill, that review will detect the privacy component and route to the privacy plugin.

The skill defines two cross-plugin handoffs, one to product counsel and one to AI governance for AI systems that make or influence decisions about individuals. It tells Claude to flag only the handoffs that are actually relevant and not to append both as boilerplate, so the wish list calls for the product counsel handoff alone.